A private equity analyst wants a forecast spreadsheet for a privately held manufacturer, which has no public annual filing to download. He asks whether he can still get one built. Task 2 (Financial Modeling) of the initiating-coverage skill in Anthropic's financial-services repository allows for his case.

Task 2 extracts historical financials and builds an Excel model with projections and scenarios, following the instructions in `references/task2-financial-modeling.md`. It requires access to company financial data in one of three forms: the latest 10-K from SEC EDGAR for a public company, financial statements or available estimates for a private company, or pre-extracted historical financials provided by the user. His manufacturer's statements fit the second form.

He does not have to run Task 1 (Company Research) first, since that research is optional business context. The skill tells Claude to verify access to the financial data before building anything.